The Claude Tag API covers part of a Bundle's life: it attaches the Bundle, detaches it, and changes parts of it. A Bundle is a named set of access that Claude uses in a Slack channel or workspace. Organization owners and Claude Tag admins can create one in claude.ai, and claude.ai is the only place where they can delete one. The API itself is in beta and limited to Claude Enterprise organizations.